**Agents are still answering fine after my Helm settings change, though `kubectl` reports that the new self-hosted Claude Managed Agents servers never came up. Can the fix wait for next sprint?**

No, fix it right away. The old servers are what's answering, and they hold the old settings only until they restart. After that, they no longer have the working settings.

For reference, the sequence after `helm upgrade` is a restart followed by a status check:

```bash
kubectl -n cma-server rollout restart deployment -l anthropic.com/role=server
kubectl -n cma-server rollout status deployment -l anthropic.com/role=server --timeout=5m
```

Correct the setting in the `server.config` value of your values file. Run `helm upgrade` again from the installed release's archive with all current values files and `--set` values, then repeat both commands until the status check passes.